**`anthropic_beta_tunnel_certificate`: what the resource manages**

`anthropic_beta_tunnel_certificate` is a resource in the Anthropic Terraform provider, the public-beta provider installed from `anthropics/anthropic`. Each instance manages one CA (certificate authority) certificate attached to a tunnel. The attachment sets a requirement for the gateway in your network: its server certificate must chain to this CA certificate.

```terraform
resource "anthropic_beta_tunnel_certificate" "example_beta_tunnel_certificate" {
  tunnel_id          = anthropic_beta_tunnel.example_beta_tunnel.id
  ca_certificate_pem = var.tunnel_ca_pem
}
```